The closing section of each running summary in the math-proof siege skill names where the next round should concentrate. The plan brief gives the judge four directions: sharpening the strongest partial result, closing the most load-bearing open gap, verifying something the attempt now depends on, or abandoning a dead line for a fresh lens. Early rounds usually explore, with varied independent reformulations and approaches. Later rounds usually exploit, with focused attempts and verification of key steps. The choice is the judge's each round.